SciCode is a benchmark, a standard test for AI models, that measures writing research code. The model writes code to solve 80 research problems drawn from 16 fields, and that code is then run against tests that scientists wrote. SciCode is one of the science benchmarks described in AI Fluency for Scientists (beta), a Claude Academy course.